**Messages 1 to 9 summarized: what goes after the block?**

Say a `claude-fable-5-2` conversation has twelve messages and the first nine were compacted by the Claude API. To preserve the thinking in the rest, send the compaction block followed by messages 10, 11 and 12, unaltered. Starting at message 11 skips one. Repeating message 9 resends summarized content. Slipping a note in ahead of message 10 adds one, and rewording message 10 changes it. Each of these violates the requirement, in beta compaction (`compact-2026-09-04`) with preserved thinking, that kept turns directly follow the summarized messages and stay unchanged.